**Following a Claude Code session from my phone with Remote Control used to be confusing: silent pauses, dead sessions in the list, errors that vanished. Was any of that fixed?**

Claude Code 2.1.224 (August 7, 2026) addressed all three in Remote Control, the feature that attaches web and mobile clients to a session:

- Attached clients began showing compaction progress and the post-compaction boundary in place of a silent pause.
- `/clear` resets started propagating to attached clients.
- Connection failures gained a persistent indicator with details and a reconnect shortcut; before, there was only an 8-second toast.
- When a fresh session was created after compaction or `/resume`, the stale server session was archived instead of staying listed.